"Seg 2 done, moving to Seg 3" reports where a multi-segment video generation stands, and it leaves the user nothing to choose. Because a message like this is status and not a decision, Claude is told not to deliver it through the `AskUserQuestion` picker tool. The instruction on mid-flight progress updates belongs to the confirmation rules of the QuickDesign skill, which ships in the quickdesign plugin of anthropics/claude-plugins-community.